A case that hangs until the runner's wall-clock ceiling fires has produced nothing to grade, yet someone comparing variants of a Claude app needs to see that it happened. The same goes for exhausted API retries, tool exceptions, grader crashes and responses served by the wrong model. Under `/claude-api build-eval`, the runner logs one line per such attempt, noting the class of failure, how many retries occurred, and `model` and `usage` whenever the call finished. The eval report tallies these per variant, alongside the number of cases. The file holding them is the `errors.jsonl` sidecar.